# Where a `capp_` identifier goes when detaching a Claude Tag Bundle

An identifier that begins with `capp_` names a Claude Tag Bundle. To tell the Claude API which Bundle to detach from a Slack channel or workspace, a caller puts that string into the URL of the DELETE request, between `bundles/` and `/targets/`. In the beta Detach Bundle endpoint, this position is the path parameter `bundle_id`, as opposed to `target_id`, which takes a `btgt_` value.